SEP-2468, the Model Context Protocol (MCP) proposal created 2026-03-25, names two conditions on which its defense against OAuth mix-up attacks depends. First, the MCP client must establish the expected issuer before it redirects the user to the authorization server. Second, the check of the returned `iss` (issuer) parameter against that expected value must be an exact simple string comparison. If the values do not match exactly, the client treats the response as invalid and aborts the authorization flow.